A colleague messages you: "I just asked Claude to search the firm's case-notes tool." You run the internal MCP server behind it, and your habit is to scroll through every container's output hoping to spot the request.

An MCP tunnel in Claude Enterprise on Docker Compose has a narrower check. The tunnel stack's proxy, the `mcp-proxy` service, logs `request completed` lines that record your MCP server's response. Run this command within 2 minutes of the test tool call:

```bash
docker compose logs --since 2m mcp-proxy | grep "request completed"
```

The `--since 2m` flag limits the output to the last two minutes, which is why timing matters, and `grep` keeps only the completed requests. Among the results, pick the line whose `request_host` is the connector's hostname and read its `status`. A `200` or `202` at the time of the request means that the tunnel works.